**Checking a model's lifecycle stage and capabilities from Java**

Java code can learn more about a Claude model through additions made on 2026-10-07. Web search and code execution support appeared in model capabilities, and `disabled` joined the thinking types there. A `line` field appeared on model objects, while lifecycle stage fields and a filter appeared on `/v1/models`. These additions to model information belong to Anthropic Java SDK 2.69.0.